**Q: The relaunch deadline passed hours ago, but one Mac still hasn't restarted Claude Desktop. Why would it hold off?**

The restart waits for certain things. From Claude Desktop v20.12914.0 (2026-12-31), when the time set in `relaunchEnforcementHours` was up, the restart also waited up to 6 hours for uploads, imports, and commands in a Terminal tab. It waited up to 6 hours more while a Mac's keychain was locked, not counting sleep. A long-running Terminal command or a locked keychain could explain your Mac's delay.

With `relaunchEnforcementHours` set to `0`, the restart doesn't wait for any of these.